A developer who wants to keep appending responses to the history as normal, and leave the timing of summarization to the Claude API, can set a trigger on input tokens. That takes a single parameter on regular requests. Once the trigger is reached the API compacts, and it then discards the content preceding the summary's compaction block. This beta behavior is named compaction at a token threshold.